A Claude Code process with a `gcpAuthRefresh` or `awsAuthRefresh` command configured normally waits while another process is running that command. To have the process execute the command on its own and skip the wait, give the value `1` to the environment variable `CLAUDE_CODE_DISABLE_AUTH_REFRESH_LOCK`. Check your version first, because this variable needs Claude Code v2.1.286 or a later release.